**Which form to use: companies and individuals**

A company seeking Anthropic's pairing of zero data retention (ZDR) and safeguards for detecting misuse submits its application through the Verification Portal form. An individual uses a different route, registering interest with the form on a claude.com page. Both routes concern Enterprise Frontier Safeguards (EFS). The claude.com page carries this caveat: "Completing this form does not guarantee your organization access to the controls." Further questions about EFS go to the customer's account team.